**Can a malicious repository steal credentials from a container running Claude Code?**

Yes, it can. Anything reachable from inside the container, including Claude Code's own credentials under `~/.claude`, is open to exfiltration by a malicious project if Claude Code was started with `--dangerously-skip-permissions`. Two habits follow from that exposure: open only trusted repositories in the container, and keep watching Claude's activities. This warning applies to running Claude Code in a development container (dev container), a setup whose protections are substantial but which, like any system, cannot block all attacks.